`timeout` and `streamIdleTimeout` are the two separate time limits in the Anthropic PHP SDK, the PHP library for the Claude API. Both are request options, and both take a number of seconds. The first, `timeout`, applies to non-streaming requests and defaults to 10 minutes. The second, `streamIdleTimeout`, applies to a stream that has already started and sets how long it may go without data before it fails, with a default of 5 minutes.

```php
use Anthropic\RequestOptions;

$client = new Client(
    requestOptions: RequestOptions::with(timeout: 120, streamIdleTimeout: 90),
);
```